A developer looking through the Claude API reference for a way to remove a user from a workspace should go to the beta organization endpoints, open workspaces, and then open members. The operation listed there for removal is Delete Workspace Member. It is part of the beta API, and it is called with the `DELETE` method on a path that carries a `workspace_id` and a `user_id`.